User profiles are mandatory on Claude Platform for two groups of end customers, the people and companies who use Claude through your product. The first group receives zero data retention (ZDR) from you on certain models. The second uses an Anthropic program, for example the Cyber Verification Program, through your platform. For all remaining end customers, a profile is required only if Anthropic has told you that your platform must use them.